# Troubleshooting: a Claude Managed Agent can't reach what it needs

These entries cover Claude Managed Agents, where each run is a session inside a sandbox described by an environment config. The first three apply when the environment's `networking` is `limited`, which allows only what has been opened.

**Creating the session fails with a 400 that lists hosts.**
The agent declares MCP servers that the environment blocks, and the error names the blocked hosts. There are two fixes. Set `allow_mcp_servers: true`, or add the domain of every declared MCP server to `allowed_hosts`. The list has to cover all of them.

**`web_search` or `web_fetch` is enabled but brings nothing back.**
Look at `allowed_hosts`. Under `limited` networking the web tools are restricted to the hosts on that list, and when it contains no hosts they return no page and no search result. Add each site that the agent must reach. Listing a site there also opens it to the sandbox.

**The job installs packages and the environment doesn't allow it.**
An agent that installs packages needs `allow_package_managers: true` on a `limited` environment. Leave the flag out for jobs that install nothing.

**The agent pushed a branch, but no pull request exists.**
Check whether the agent has the GitHub MCP server. A `github_repository` mount supplies files only. The agent can edit in the mount and push through `bash`, but opening the pull request takes the MCP tool `create_pull_request`. After adding the server, revisit the first entry, because under `limited` networking a newly declared MCP server must be allowed before a session can be created.